**What is the 5-minute preflight runbook for Zoom Video SDK on iOS, and does the skill break if I delete it?**

The Video SDK iOS 5-Minute Preflight Runbook is the file `skills/video-sdk/ios/RUNBOOK.md` in the partner-built Zoom plugin, which lives in Anthropic's knowledge-work-plugins GitHub repository. It is a short checklist to run before deep debugging of a Zoom Video SDK iOS integration. The runbook describes itself as an operational convention that is recommended, not a required skill file. The skill's entrypoint is `SKILL.md`, so the runbook is an optional companion to that file and not the place where the skill starts.